**Decision Guide: Choosing a Skill in WooCommerce Customer Support by Chatway**

WooCommerce Customer Support by Chatway, a plugin in the Claude marketplace, divides its support work among six skills. The right one depends on the task at hand.

**A messaging channel needs to reach the Chatway inbox.** Choose `chatway-connect-channels`. It handles email, Instagram, Facebook Messenger and WhatsApp Business, checks which of the channels are connected already, and explains the requirements of each.

**Activity needs handling as it happens.** Choose `chatway-real-time-events`. After subscribing to Chatway MCP Events, it processes incoming event callbacks, meaning notices of events such as human handoff requests, resolutions, assignments, visitor messages and new conversations.

**Background is needed before anyone replies.** Choose `chatway-customer-context` for customer history, repeat issues, account context or a handoff brief. It looks at a customer's past interactions, earlier issues and history in Chatway.

**A customer is waiting for an answer.** Choose `chatway-ai-reply-assistant` for live chat conversations, support tickets and reply drafts. It both drafts and sends replies, based on conversation history and the user's Chatway knowledge base.

**A conversation may need a person.** Choose `chatway-smart-routing` for helpdesk routing, ticket assignment, live chat handoffs and support escalations. It finds the Chatway conversations that require human assistance and sends them to the right support agents.

**The question concerns patterns across conversations.** Choose `chatway-support-insights`. Its analysis of Chatway customer conversations identifies knowledge gaps, support trends and recurring issues, which suits support quality audits, live chat trend analysis and weekly support inbox reviews.